When a company opens a new location, expands or files a major permit, it is spending money and its current vendors may not scale with it, so that event earns 10 out of 10. A company hiring for a role tied to what the business owner sells has approved budget already, which earns 9. These are the two highest ratings for signal, the measure of present activity that supplies 40% of a lead's score in lead-finder, a skill in Anthropic's Small Business plugin. Its guide says signal is what separates a prospect list from a directory.